**Reading the ID of a deleted resource in Ruby**

After a delete call, the identifier of the removed resource comes back in a field named for that resource, such as `skill_id` for a skill, `message_batch_id` for a message batch, or `telemetry_destination_id` for a telemetry destination. The Anthropic Ruby SDK introduced those on 2026-12-14 in 2.21.0, reached Claude Tag deletes on 2026-12-18 in 2.23.0, and covered further deletes on 2026-12-21 in 2.24.0. Each of these releases deprecated the generic `id` field on the responses it changed.